Whichever way a team reaches Claude on Google Cloud, through the Anthropic managed or the Google managed offering of Claude Models on Google Cloud, desktop control has stable status there. The same holds on Microsoft Foundry, on Claude Platform on AWS, on Amazon Bedrock including bedrock-runtime, and on the Claude API itself. The feature with that status across all of them is the computer use tool.